**I saw a "Verified" label on Smooth UX in the Claude marketplace. That means Anthropic confirmed who the developer is, correct? And where would I find it when browsing?**

That's correct. Smooth UX, made by Thinh Le, carries the Verified developer tier. The marketplace explains the tier this way: "Verified plugins come from developers whose identity Anthropic has verified." The label, as worded, is about the identity of the developer behind the plugin. For browsing, Smooth UX is filed under two categories in the Claude marketplace, Engineering and Code. It is a plugin for making React and Next.js web apps feel responsive.